**I cloned the MCP Inspector repo to work on its UI. Should I be using `--dev`, and does that flag apply to every mode?**

Use it, but note that `--dev` is a web-only flag. It makes the MCP Inspector run the Vite dev server rather than serve the pre-built bundle, which is what matters when you're developing the Inspector itself:

```bash
mcp-inspector --web --dev
```

Without `--dev`, production `--web` serves a built bundle. The published package always includes that bundle. A fresh source checkout like yours does not, so if you launch plain `--web` from it, the runner builds the bundle on demand the first time.